For an MCP server that should hold no protocol-required state for subscribers, SEP-3415 (2026-10-05, status Final) offers a request/response way to deliver events. The subscription begins with the client's first call, made with a `null` cursor, so a separate subscribe step does not exist. Each call passes the event's name, its arguments and the cursor, an opaque resume marker defined by the server. This is the poll mode of the Events extension, for Model Context Protocol revision `2026-07-28` onward, and its method is `events/poll`.